**`sandbox.filesystem.allowRead` on macOS**

`sandbox.filesystem.allowRead` is the Claude Code setting that restores certain file operations in the macOS sandbox. Version 2.1.361, released January 6, 2027, changed that sandbox so that `mv`, `rmdir` and saves by rename fail in a folder that is writable but denied for reading. Adding the folder to `sandbox.filesystem.allowRead` allows the three operations there again.